**I've published npm and PyPI servers to the MCP Registry before. For my Rust crate, which runner goes in `runtimeHint`? Surely Cargo has something like `npx`.**

It doesn't. npm has `npx`, PyPI has `uvx`, and NuGet has `dnx` (.NET 10 SDK Preview 6+), all of which run a package per invocation. Cargo has no equivalent. A crate is installed one time with `cargo install <crate>` and then executed by binary name. For that reason, the documented Cargo entry for `server.json`, the file describing your server to the MCP Registry (currently in preview), leaves `runtimeHint` out on purpose:

```json
{
  "registryType": "cargo",
  "identifier": "widget-mcp",
  "version": "0.3.0",
  "transport": {
    "type": "stdio"
  }
}
```